`default_header("anthropic-workspace-id", id)` on a client builder sets the workspace for a whole Claude API client in Anthropic's beta Rust SDK. It is meant for keys that aren't scoped to one workspace.

```rust
let client = anthropic::ClientBuilder::from_env()
    .default_header("anthropic-workspace-id", id)
    .build()?;
```

The Admin API refuses that header. The alternative is to set `.workspace_id("wrkspc_...")` on each request's params.